Before running a night's worth of utility-meter photos through Claude, a developer wants to learn which ones would be shrunk, without running the model on each.

The Claude API's Token counting endpoint can do this for embedded images. It honors the `transformations` field and rejects an embedded image just as the Messages API would. She sends each photo for counting in a block set to refuse resizing:

```json
{
  "type": "image",
  "source": { "type": "base64", "media_type": "image/png", "data": "..." },
  "transformations": { "oversized_image": "error" }
}
```

A photo that would be resized is caught before inference. The check does not extend to photos supplied by URL or file ID, because counting rejects those instead of fetching them. Marked images from those sources get their size check only when the Messages request is sent.